A game studio's C# build pipeline creates localization agents and names the region where each one's model calls should run. After the studio repointed its self-hosted Claude Managed Agents server from `anthropic` to `foundry`, creating new agents was refused, while the old agents carried on and still displayed their regions.

The field is `inference_geo`, written `InferenceGeo` in C# and Go and `inferenceGeo` in Java and PHP. Only the `anthropic` inference provider supports it, and a server on any other provider refuses requests that set it, so the pipeline has to drop the field or the server has to return to `anthropic`. The old agents are the less visible problem: their region is shown but ignored, with no warning. The check belongs before the switch: confirm that the new provider runs in the region the agents pin.